`textChunkLimit` and `chunkMode` govern how the Telegram plugin for Claude Code splits long replies. `textChunkLimit` sets the split threshold, which matters because Telegram rejects messages over 4096 characters. `chunkMode` chooses the strategy: `length` cuts exactly at the limit, and `newline` prefers paragraph boundaries. Both keys are set with `/telegram:access set <key> <value>`.